**Q: Does Anthropic's AI course for pK–12 teachers deal with ethics and student data, or is it only prompting tips?**

Ethics is a core part of it. The Claude Academy course "AI Fluency for pK–12 educators" teaches the Delegation-Diligence loop, a pairing of two competencies from the 4D Framework (Delegation, Description, Discernment, Diligence), as its approach to working ethically with AI. You learn to apply the loop to protect student data and to navigate ethical gray areas in your teaching practice. The three-lesson part "Using AI responsibly" includes practice in responsible data handling on everyday tasks.